A write grant on a Claude Enterprise connector changes what Claude can do in the connected application for one group. A connector is Claude's link to a system such as a ticket tracker or wiki, and with write access Claude can change that system on behalf of the group's members instead of only reading it. Responsibility has a defined home: the risk sits with the risk owner who accepted the grant.